**Is a task budget locked in once the loop starts? My Go agent began a small bug fix, and now the user wants the whole module cleaned up.**

No, you can change it. Task budgets (a Messages API beta, header `task-budgets-2026-03-13`, on supported models such as Claude Opus 5.6) give Claude an advisory token allowance for an agentic loop. On the next request, send a new budget in the top-level output config. In Go and C#, that is `TaskBudget` inside `OutputConfig`. Java and PHP use `taskBudget` inside `outputConfig`, and the base names are `task_budget` and `output_config`.

Expect a caching cost. The budget is part of the rendered prompt, so the new value won't match prompt cache entries created under the old one.